**The upload succeeded, but how does Claude see the document?**

*Total beginner here. My call to `client.files().upload(...)` in the Anthropic Rust SDK gave me back a value I named `file`. I assumed I'd now type its name into my prompt text. Is that how Claude finds the PDF?*

The link is made with a content block instead, meaning one of the pieces that make up a message. Build a document block from the uploaded file's ID with `DocumentBlockParam::from_file_id`, and convert it with `.into()` so that it fits in a list of content blocks:

```rust
use anthropic::types::messages::{ContentBlockParam, DocumentBlockParam};

let question = MessageParam::user([
    DocumentBlockParam::from_file_id(&file.id).into(),
    ContentBlockParam::text("List the action items in this document."),
]);
```

Here `file` is exactly what the Files API upload returned, and `&file.id` is the part of it that the block needs.